During code review at a used-bookstore chain, a colleague flags a C# line that grabs the first item of Claude's response and deserializes it blindly. The inventory app turns handwritten-note transcriptions into records, and the reviewer wants the read to be safe when no text is present.

The app uses structured outputs, which make the Claude API return JSON that follows a schema sent with the request. That JSON sits in a text content block. Anthropic's raw-schema example for the Claude C# SDK filters by block type and deserializes only on a match:

```csharp
if (response.Content.Select(block => block.Value).OfType<TextBlock>().FirstOrDefault() is { } textBlock)
{
    var book = JsonSerializer.Deserialize<JsonElement>(textBlock.Text);
    Console.WriteLine(book);
}
```

`Select` unwraps each block's `Value`, `OfType<TextBlock>()` keeps the text blocks, and `FirstOrDefault()` takes the first. The `is { } textBlock` pattern succeeds only when one was found, so `textBlock.Text` is read into a `JsonElement` only inside the guard.